Code Modernization, a Claude marketplace plugin for legacy codebases, carries out one of three kinds of change once the user has approved its modernization plan: an upgrade, a rewrite or a rebuild. According to the plugin's listing on claude.com, the result comes with "independent proof that the new code behaves like the old."